**Q: My understanding is that detailed trigger examples for a Claude Code plugin agent go in the body of the file rather than the frontmatter. Correct?**

Correct. The agent-development skill in Anthropic's plugin-dev toolkit puts them in the agent's Markdown body under a "When to invoke" heading. The frontmatter's `description` field carries the triggering conditions, a short summary of the scenarios and a pointer to that heading.

Under the heading go two to four representative scenarios written as prose bullets. Each bullet gives a bolded scenario name, then what the situation looks like and what the agent should do. The skill's template shows the shape:

```markdown
## When to invoke

[Two to four representative scenarios written as prose, e.g.:]
- **[Scenario name].** [What the situation looks like and what the agent should do.]
- **[Scenario name].** [Same.]
```